# Routing Rules for a Tool Dispatcher That Supports Claude Async Tools

A dispatcher receives Claude's tool calls and has to pick how to answer each one. With async tools in the Claude API, on a model that supports them, one option is a *running result*: a first `tool_result` with `"status": "running"`, followed later by the outcome. These rules say when that option exists.

**Rule 1: Begin with the tool.** A running result is possible only for a custom tool, and the current request must contain its definition. A tool that was removed from the request no longer qualifies.

**Rule 2: Send these calls down the ordinary path.**

| Call | Async possible? |
| --- | --- |
| Bash, text editor, memory, computer use (Anthropic-schema client tools) | No |
| Server tool | No |
| MCP connector tool | No |
| The wait tool, which Claude calls to wait for a result | No |
| A call from Claude's code (programmatic tool calling) | No |
| A call whose result has `tool_reference` blocks | No |

Two of these rows depend on the call and not on the tool: who made the call, and what its result contains. Checking the tool name alone isn't enough.

**Rule 3: Reroute slow commands.** If long jobs reach the dispatcher through an Anthropic-schema client tool such as bash, define a custom tool for those jobs and let the agent use it.

**Rule 4: The ordinary path may still set `status`.** Every tool that your application runs, bash included, can answer with a first result marked `completed` or `failed`. That kind of call works without the wait tool in `tools`. The wait tool's entry becomes mandatory when `messages` contain a running result or a late result.